A 400 response to activating your Amazon S3 bucket through the Admin API may come with an itemized account of what went wrong. Each item in `error.details.failed_checks` gives a `check`, a `role`, and a `message`. Resolve all of them and repeat the activate call, keeping in mind that `already_registered` follows its own procedure. You can recognize this External Storage error (customer-owned storage, Enterprise Frontier Safeguards beta) by `error.details.error_code`, which is set to `storage_verification_failed`.